The bioRxiv Connector for Claude, which accesses the bioRxiv and medRxiv preprint servers, provides eight tools. Five of them have names that begin with "search": `search_biorxiv_publications`, `search_by_funder`, `search_published_articles`, `search_publisher_articles` and `search_preprints`. The other three begin with "get": `get_categories`, `get_preprint` and `get_content_statistics`. All eight are named on the connector's listing in the Claude marketplace on claude.com.